**Uploading a Skill with an `api-key` header**

A request that creates a Skill for Claude and passes its credential in `api-key` instead of `Authorization: Bearer` is the Microsoft Foundry form of the call. The host begins with the Foundry resource, and the path has `/anthropic` in front of `/v1/skills`:

```bash
curl https://$ANTHROPIC_FOUNDRY_RESOURCE.services.ai.azure.com/anthropic/v1/skills \
    -H 'Content-Type: multipart/form-data' \
    -H 'anthropic-version: 2026-10-21' \
    -H "api-key: $ANTHROPIC_FOUNDRY_API_KEY" \
    -F 'files[]=@/path/to/file'
```

Files are attached as multipart form-data under `files[]`. This command reaches the beta Create Skill endpoint through Foundry.